An incident-investigation agent for a DevOps team makes many turns per alert and writes long reports through the Claude API. On the old model, changing the effort level visibly shifts its eval results. The team can afford repeat runs on only a few configurations and assumes they belong on the small, cheap models.

The profile points elsewhere. In a cost search over a grid of Claude model tiers (rows) and effort levels (columns), a workload that the round-0 diagnostic finds output-heavy, multi-turn and effort-sensitive is expected to have its cheapest acceptable configuration near the top rows' low-effort cells. A stronger model tends to spend fewer tokens on the same task, so it can win on cost as well as score.

The team should budget its repeats there. The pattern is benchmark-dependent, so the search verifies it on the team's own eval.